**Required fields in a bash tool definition**

A bash tool definition in the Claude API is the entry in a request's `tools` list that lets Claude request shell commands for the application to run. It has two required fields, `type` and `name`. The `type` holds the tool version, currently `bash_20250124`. The `name` is fixed and must be `bash`. A complete definition in JSON looks like this:

```json
{"type": "bash_20250124", "name": "bash"}
```